**An 81,000-token write just before the context was summarized**

Writing 81,000 tokens to the prompt cache rather than reading them pushed a summarization pass from $0.04 USD to $0.21 USD. Session cost for the Claude Sonnet 5 triage agent reached $0.92 USD in Anthropic's August 25, 2026 run, compared with $0.75 USD when the changes came on the first request after the first compaction. The cause was timing: the effort switch and the added tool were placed on the request that triggered compaction.